All model traffic at Aisha's fintech company passes through an internal gateway, and she wants each Claude Desktop user identified there by their company login.

The Enterprise Admin Console, Anthropic's hosted console for Claude Desktop 3P settings, supports this on the **Connection** page under **Organization settings > Desktop 3P**. For an LLM gateway used with her identity provider, Aisha sets **Credential kind** to **Interactive sign-in** and fills in **Gateway SSO IdP (OIDC)** with the issuer URL and client ID. Claude Desktop sends the user's token to the gateway on every request, and validating that token is the gateway's job.

The setup differs for a gateway that runs its own sign-in, such as a Claude apps gateway. There she would still choose **Interactive sign-in** but leave **Gateway SSO IdP (OIDC)** empty.